**Test specification: an advisor tool agent loop in Python**

*Subject.* A loop calling `client.beta.messages.create` with `betas=["advisor-tool-2026-03-01"]` and the beta advisor tool, which lets an executor model consult a stronger advisor model. The loop also sends a nudge, a user message reminding the executor to consult. The control flow under test:

```python
if response.stop_reason == "pause_turn":
    continue
if response.stop_reason != "tool_use":
    break
results = run_your_tools(response.content)
if results:
    messages.append({"role": "user", "content": results})
if turn == NUDGE_TURN - 1 and not advisor_called:
    messages.append({"role": "user", "content": NUDGE_TEXT})
```

`run_your_tools` is your client tool dispatch, `advisor_called` records whether a consult has occurred, and turns run from 1 to `MAX_TURNS = 10`.

| Case | Stubbed response | Expected behavior |
| --- | --- | --- |
| Pending server tool | `pause_turn` | No tools run; the request is re-sent for the API to complete the call. |
| Two client calls | `tool_use` with two `tool_use` blocks | One user message holds two `tool_result` blocks, each `tool_use_id` equal to its block's `id`. |
| Nudge position | `tool_use` on turn 1, no consult, `NUDGE_TURN = 2` | The reminder follows the results message and precedes assistant turn 2. |
| Finished | `end_turn` | The loop exits. |
| Never finishes | `tool_use` every time | The loop stops after 10 turns. |
| Truncated | `max_tokens` | The loop exits to recovery code. |

The default of 2 aims at the point after the executor has oriented on the task and before it chooses an approach.

*Recovery assertions.* After `max_tokens`, the cut-off assistant turn must never be the last message re-sent. That is a prefill, which Claude 4.6 and later models reject. Recovery either removes the turn and retries with a larger `max_tokens`, or, when the turn holds no `tool_use` block, keeps it and adds a new user message to continue.